**Hard-coding a "no reasoning" flag across several Claude models**

*My router picks a different Claude model per request. I'd like one constant that shuts reasoning off for all of them. Safe?*

The constant exists, but it isn't universal. In a Messages API request, this value turns off adaptive thinking, the mode in which Claude chooses for itself whether and how long to think:

```json
{"thinking": {"type": "disabled"}}
```

It works only on models that accept `disabled`, so check each model in your router before applying the value everywhere. Where a model doesn't take it, you can still cut reasoning down with the effort setting: at `low`, Claude thinks as little as possible and skips thinking where speed matters most. The flag belongs to the Messages API. In Managed Agents, adaptive thinking is always on.